A clinical development lead has a strong phase 2 result and wonders which adjustments stand between it and the effect expected in phase 3. She wants a checklist to hold against a forecast.

The style guide of Anthropic's Clinical Trial Forecast skill, which estimates a trial's probability of success, lists the steps for deriving the forecast trial's effect from earlier data. Each is covered where it applies:

- The observed phase 2 delta and its sampling error.
- The selection (winner's-curse) correction.
- The phase 2 to phase 3 retention or attenuation, and its calibration on precedent pairs.
- The design-change penalties.
- The translation to a second co-primary endpoint.
- The reference arm for a head-to-head comparison.

For every step that applies, Claude is to set out the evidence, the alternatives considered and the estimate's sensitivity in full.